After a busy quarter, Grace, a junior product lawyer, considers writing a long risk memo for every upcoming release just to be safe. Only one of those releases has an issue that the ordinary review left unsettled.

The Product Counsel Plugin in Anthropic's claude-for-legal repository has a skill for that one case. The feature-risk-assessment skill is a deep dive on a single issue, used when a launch review isn't enough. Its main users are product counsel and, for escalated items, the GC (general counsel) or legal leadership.

The plugin's README advises against Grace's broader plan. It says the assessment "is for the 10% of launches that need depth" and adds: "Most don't — don't generate paperwork." Grace runs the usual category-by-category review, `/product-legal:launch-review`, on her releases and keeps feature-risk-assessment for the one unresolved issue.